**Libraries** is what a member's custom role must be able to manage for that member to allow a custom Skill that failed Claude Enterprise's content scan. Organization owners have the same ability. A failed scan blocks a Skill from use in claude.ai and Claude Cowork, and this allowance is available for some of the failed Skills, so it shouldn't be assumed for every one.